# Troubleshooting: Claude Tag BigQuery queries fail with "Request is prohibited by organization's policy"

**Symptom.** The BigQuery connector is set up in Claude Tag, but Claude's queries fail with this message, and the error details include a `vpcServiceControlsUniqueIdentifier`:

```text
Request is prohibited by organization's policy
```

**Cause.** The Google Cloud project holding the BigQuery data sits inside a VPC Service Controls perimeter that does not yet admit the service account created for Claude.

**Two approaches to avoid.**

- Allowlisting Anthropic's published egress IP range in an access level leaves the queries failing. They reach the perimeter from inside Google Cloud rather than from that IP range.
- Admitting the source project by its number is unreliable. The source your perimeter sees is a Google Cloud project that Anthropic owns, and it can change without notice.

**Fix.** Add an ingress rule to the perimeter with these three settings:

| Part of the rule | Setting |
|---|---|
| Identity | The service account you created for Claude |
| Source | Any source (an access level of `*`) |
| Target | The BigQuery API (`bigquery.googleapis.com`) on the project inside the perimeter |

**Check.** Ask Claude to run the query that failed. When the rule works, the query returns results.

**Side effect to know about.** Because the rule accepts any source, the perimeter does not stop a leaked key for this service account. A request authenticated with any of the account's valid keys passes the rule no matter where it comes from.